**My monitor hits Anthropic's `usage_report/messages` every five seconds. Too often? Should I also sleep a minute between pages?**

Five seconds is too often. For the legacy Admin API reports, `GET /v1/organizations/usage_report/messages` and `GET /v1/organizations/cost_report`, keep repeated polling to about one round per minute. Faster checks would gain you little anyway: the usage report lags by about 30 minutes, and its smallest bucket, `1m`, appears only after that minute ends.

Paging is a different matter and doesn't need the pause. When a response has `has_more` set to true, you can follow `next_page` more quickly than once a minute until the result is complete. Put the wait between polling cycles, and fetch the pages of a single cycle without it.